**What controls exist on risk detection spending?**

*Budget review is next week and I've been asked to list every mechanism that bounds what risk detection can spend in our self-hosted Claude Managed Agents deployment. What goes on that list?*

Two items. The first is agent selection: an administrator decides which agents are reviewed and can select fewer of them to bring spend down. The second is the daily spend limit, which stops checks at $2,000 USD, measured at list prices.

They work differently. Agent selection is a choice that an administrator makes about scope, while the daily limit is a ceiling at which checks stop. The spend that both of them bound comes from Claude Haiku 5.5 calls, which your server's inference provider bills to you.